**Q: I just turned on Claude Science in Claude. Do I have to activate skills one by one, or does it figure that out?**

You don't have to activate them for each task. A skill is a set of instructions that Claude loads when a task calls for them, and in Claude Science, Claude can load the relevant skill on its own based on what you ask. Skills come with the plugins that make up Claude Science.

If you'd rather decide which skill gets used, type `/` in the message box and select the skill. Both routes work: describe your task and let Claude load a skill, or pick one yourself with `/`.